**Fields to parse after redacting a memory version on the Claude API**

Code that handles the result of redacting a memory version (one recorded change to a memory) can expect fields that fall into a few groups. Identifiers are `id`, `memory_id` and `memory_store_id`. The kind of record appears in `type`, shown as `"memory_version"`, and in `operation`, with `"created"` as a sample value. `content`, `content_sha256`, `content_size_bytes` and `path` form another group. Creation is covered by `created_at` and `created_by`, and redaction by `redacted_at` and `redacted_by`. These thirteen fields make up the sample 200 response of the Claude API's beta endpoint Redact a Memory Version.